**`pollIntervalMs` on an MCP task**

`pollIntervalMs` is an optional field that a Model Context Protocol (MCP) server puts on a long-running task to set the milliseconds between Claude Code's `tasks/get` status requests. Claude Code reads it again from each `tasks/get` response, so the server can change the pace while the task runs. Outside the cloud, meaning outside cloud sessions and claude.ai chats, Claude Code clamps the value to between 250 and 30000. It uses 2000 there when the field is absent or `null`.